**Do I have to hand Anthropic Google's signing keys so it can trust tokens from my workload?**

No. With Workload Identity Federation (WIF) from Google Cloud to the Claude API, Anthropic validates Google-signed identity tokens directly through standard OpenID Connect (OIDC) discovery. The tokens name `https://accounts.google.com` as their issuer, and Google publishes its OIDC discovery document publicly. Validation therefore calls for no extra configuration in Google Cloud.

On the Anthropic side, you register a federation issuer in discovery mode:

```json
{
  "name": "gcp",
  "issuer_url": "https://accounts.google.com",
  "jwks": { "type": "discovery" }
}
```

The Google-side work that remains is about the workload's identity: attach a user-managed Google service account, and on GKE enable Workload Identity and bind the Kubernetes service account to the Google one.